**Q: I run the same project status report every week and I'm tired of retyping the long prompt. Is there a way to save the process in Claude?**

Create a custom Skill. A Skill for status reporting embeds all the steps involved in the process, so the workflow is stored instead of being re-explained each time. Once the Skill exists, you can use it anywhere in Claude by referencing its name or its description, and that reference triggers Claude to run the workflow automatically. For a recurring report, the steps you would put in it are the ones your prompt already covers, such as which connected tools to search, what to record for each task and what the finished tracker should look like.